**What an app reads to render Claude's questions (Claude Agent SDK)**

Displaying one of Claude's clarifying questions takes its full wording, a short label, the choices on offer, and a flag for whether the user may pick more than one. The Claude Agent SDK supplies these as `question`, `header`, `options` and `multiSelect`, in that order. One such object looks like this:

```json
{
  "question": "Which sections should I include?",
  "header": "Sections",
  "options": [
    { "label": "Introduction", "description": "Opening context" },
    { "label": "Conclusion", "description": "Final summary" }
  ],
  "multiSelect": true
}
```

Objects of this shape are the entries of the `questions` array in the `AskUserQuestion` tool input.